To keep Web Fetch away from a site in Code sessions without extending the block to the Claude tab, an administrator of Claude Desktop on third-party (3P), version 19.9903.0 or later, writes the site entry as an object:

```json
[{ "tool": "WebFetch(domain:example.com)", "surfaces": ["code"] }, "mcp__none__none"]
```

That array is the `disabledBuiltinTools` value, and `mcp__none__none` supplies the one plain name that the list should retain. Organizations using a Claude apps gateway must leave this form out of the gateway's configuration, as such an object prevents the gateway from starting.